Credits haven't been subtracted from the cost figures that Claude Platform's beta Usage and Cost Analytics API returns. `/v1/organizations/analytics/cost` gives two numbers, each a decimal string in cents, where `"1250.5"` means $12.505. One is the list price, found in `list_amount`. The other has discounts applied but comes before credits, and it is found in `amount`.